An operations engineer for a chain of fitness clubs has installed Anthropic's Terraform provider and exported an API key. He is about to describe the clubs' Slack channels in code and wonders how the provider knows which organization those channels belong to.

The provider block carries that information. To manage Claude Tag with Terraform, he sets `organization_id` in the provider block to the ID of his Claude Enterprise organization.

That argument is separate from the credential. The key, an Enterprise Admin API key, comes from the `ANTHROPIC_API_KEY` environment variable, while `organization_id` is written in the provider block. He needs both in place before he adds resources such as `anthropic_beta_claude_tag_slack_channel`. Those resources call the Claude Tag API, which is in beta and available only to Claude Enterprise organizations.